**Audit finding: our Claude Managed Agents agent fetched a URL, but our YAML-to-JSON generator emits nothing about web access. Where did the capability come from?**

Check whether the generator emits the prebuilt toolset with no overrides:

```json
{ "type": "agent_toolset_20260401" }
```

That single line enables all eight built-in tools, and `web_search` and `web_fetch` are two of the eight. Saying nothing about them leaves them on. To remove them, have the generator list both in `configs`, the array of per-tool overrides, with `enabled` set to `false`:

```json
{
  "type": "agent_toolset_20260401",
  "configs": [
    { "name": "web_fetch", "enabled": false },
    { "name": "web_search", "enabled": false }
  ]
}
```

The other six tools (`bash`, `read`, `write`, `edit`, `glob`, `grep`) are untouched by these two entries.